**Q: I ran `claude --resume` and expected every conversation on my machine. The list is short, some rows say `bg`, and one session came from a different folder. What decides this list?**

Claude Code stores sessions per project directory, so the session picker, the list that `claude --resume` opens, starts with a narrow view. By default it shows two groups:

- Sessions from the current worktree. Background sessions are included, and they are the rows marked `bg`.
- Sessions that were started elsewhere and added the current directory with `/add-dir`.

The second group likely explains the session from another folder. To see more, press `Ctrl+W` for all worktrees of the repository or `Ctrl+A` for every project on this machine.